The aia-generation skill in Anthropic's ai-governance-legal plugin (claude-for-legal repository) asks during intake where an AI system sits in the workflow, and it offers three categories. An assistive system is one whose output a human reviews. An augmentative system is one a human can override but usually doesn't. An automated system has no human in the loop. The question is part of describing the system before the AI impact assessment is written.